Before approving a new tool for her department, Mei, a marketing operations lead, likes to inventory what know-how it brings along. She has seen the commands people type and now wants to know which bodies of guidance come in the package.

Anthropic's Marketing plugin lists these separately from its slash commands, as skills: named areas of marketing guidance such as templates, frameworks and methodology. It includes five:

- `content-creation`
- `campaign-planning`
- `brand-voice`
- `competitive-analysis`
- `performance-analytics`

The five line up with the areas the plugin covers, namely content creation, campaign planning, brand voice management, competitive analysis and performance reporting. Mei notes in her inventory that skill names carry no leading slash and differ from the command names: the skill is `campaign-planning` while the command is `/campaign-plan`, and the skill is `brand-voice` while the command is `/brand-review`.